**My Claude Agent SDK script got an error result from the first `query()`, and the follow-up query never ran. Why?**

A single-shot `query()` call first yields the error result as a message and then throws in TypeScript or raises in Python. If nothing catches that exception, your script stops before it reaches the next call. Put the message loop inside `try`/`catch` (TypeScript) or `try`/`except` (Python), and a later query that follows up, continues or resumes the session will still run.

```python
try:
    async for message in query(
        prompt="Analyze the auth module",
        options=ClaudeAgentOptions(allowed_tools=["Read", "Glob", "Grep"]),
    ):
        if isinstance(message, ResultMessage) and message.subtype == "success":
            print(message.result)
except Exception as error:
    print(f"Session ended with an error: {error}")
```

This snippet belongs in an async function, with `query`, `ClaudeAgentOptions` and `ResultMessage` imported from `claude_agent_sdk`.